Only two kinds of account can return the model's earlier thinking in a later request to Claude Sonnet 5.5: the account that produced it, and a linked account. The rule, stated in Anthropic's changelog entry for the model, covers thinking blocks, the portions of a response that hold the thinking. If one account generates such blocks with Sonnet 5.5, a second account with no link to it cannot send them back.